**GKE is serving both the old and new Agent Sandbox APIs on our cluster, so our `v1alpha1` sandboxes are safe for now, right?**

They aren't. When GKE serves both APIs, which is from 1.36.3-gke.1767000 up to but not including 1.37.2-gke.1325000, self-hosted Claude Managed Agents sandboxes that haven't moved can break. Hold automatic upgrades with a maintenance exclusion and move to `v1beta1` immediately.

The situation is less urgent on earlier versions. Before 1.36.3-gke.1767000, GKE serves `v1alpha1`, and the path is to hold upgrades and then move to `v1beta1`. In both ranges the hold comes first, and the move has to finish before the exclusion ends. From 1.37.2-gke.1325000 on, GKE removes `v1alpha1`, and a recovery procedure applies instead.